A bookkeeper whose days are mostly spent checking bank statements wonders whether automating that task has made a real difference to anyone in a similar seat. Anthropic's case study of Campfire, an accounting software provider that builds on Claude, includes one customer's account.

That customer was moved to tears when describing Campfire's bank reconciliation functionality, called it "life-changing," and noted that it eliminated what had previously consumed 80% of their bandwidth. The functionality in question is Claude-powered automated bank reconciliation, which parses bank statements and identifies discrepancies. The 80% figure is that single customer's description of their own workload. It is separate from the 90% reduction in time spent on bank reconciliations that the case study reports for Campfire's customers.